Something has to record which Claude organization belongs to which customer in your app. In the Claude Platform OAuth beta, linked billing splits that job between two objects. Your side holds a profile that you created in your own organization for the customer, called the user profile (`uprof_…`). The act of linking then produces the record joining the customer's Claude organization to that profile, called the connection, whose `connection_id` begins with `ocon_`. An app saves the two identifiers when the link happens and relies on them when it manages the customer in the Claude Console or from server code.